**Q: I'd like to propose retiring a piece of the Model Context Protocol spec. Is a quick pull request enough, or is there paperwork?**

You need a SEP, because SEP-2596 (Final, created 2026-04-17) treats deprecation as a specification change. Your deprecation SEP MUST do four things:

- Name the feature and link to its definition in `schema.ts` (where applicable) and in the specification prose.
- Give the rationale against the deprecation criteria: superseded, a security, privacy, or interoperability risk that cannot be mitigated in place, or negligible adoption relative to maintenance cost.
- Document the migration path, or say explicitly that none is required.
- Specify the minimum deprecation window, meaning the number of months the feature must stay Deprecated before it becomes eligible for removal.

Staying silent about migration does not satisfy the third item.